**Making batching explicit in Claude API tool use**

When Claude works through tools sequentially, each call costs one more request/response cycle. One way to discourage this is to offer Claude an additional tool that does no work of its own and merely bundles multiple invocations of the real tools. Claude fills in the bundle, and the developer's code opens it and runs everything together. The Claude Cookbook presented this meta-tool in a recipe dated March 5, 2025, and called it a batch tool.